**Catching up after a day without signal**

Ecologists use a laptop app that has an agent classify camera-trap notes in the background. They start a job at the field station, lose their connection on the trail, and come back to a progress panel that missed everything.

The job is a workflow run in Claude Managed Agents (beta): the server executes a program the agent wrote to run many agents. Its `workflow_run.*` events arrive on the session's event stream, which is the stream of the primary thread. The same events are also returned when you list the session's events.

After reconnecting, the app can list the session's events, replay the run events such as `workflow_run.created` and `workflow_run.status_ended` to rebuild the panel, and then follow the stream live. A webhook receiver wouldn't close the gap, because run events don't trigger webhooks.